**Comparison: `base64` and `url` image sources in the Claude Messages API**

An image block tells Claude where its picture comes from through the `source` object, which supports two types. Claude reads images and text together in one request, an ability called vision. The supported media types are `image/jpeg`, `image/png`, `image/gif` and `image/webp`.

| | `base64` | `url` |
| --- | --- | --- |
| What the block carries | The encoded image itself | The image's address |
| Fields shown in `source` | `type`, `media_type`, `data` | `type`, `url` |
| Work in your code | Fetch and encode the bytes | Supply the URL string |

Either block belongs in the `content` array of a `user` message, beside a `text` block with the question. This Python example builds both blocks for one JPEG and sends each to Claude Opus 5.6:

```python
import anthropic
import base64
import httpx2

image_url = "https://platform.claude.com/docs/images/vision-example.jpg"
image_data = base64.standard_b64encode(httpx2.get(image_url).content).decode("utf-8")

encoded = {
    "type": "image",
    "source": {"type": "base64", "media_type": "image/jpeg", "data": image_data},
}
linked = {"type": "image", "source": {"type": "url", "url": image_url}}

for image in (encoded, linked):
    message = anthropic.Anthropic().messages.create(
        model="claude-opus-5-6",
        max_tokens=1024,
        messages=[
            {
                "role": "user",
                "content": [image, {"type": "text", "text": "What is in the above image?"}],
            }
        ],
    )
    print(next(block.text for block in message.content if block.type == "text"))
```

The `print` line searches by block type instead of taking the first item in `content`. A response's `text` block can come after a `thinking` block, and thinking is always on for Claude Opus 5.6, so the first block may not hold the answer.